**Worked example: a Claude Cowork session across a day and a night**

This example follows one person, Dana, using Claude Cowork, the part of Anthropic's Claude product where work runs in sessions. It assumes that Dana has the remote sessions that Anthropic announced in beta on July 7, 2026.

*Late afternoon.* Dana starts a Cowork session on her laptop, then shuts the lid and leaves for the train. The session is running remotely, so closing the laptop does not end it, and the work goes on.

*On the train.* She opens Claude on her phone. The session and its files were saved to her Claude account, which lets her pick up the same session there.

*Overnight.* Dana has a scheduled task, meaning one set to run at a later time. Her laptop is closed and her phone is switched off. The task runs anyway, since with remote sessions scheduled tasks run even when none of the user's devices is online.

*Next morning.* From a browser on a different computer, Dana signs in to the same account and resumes the session with its files.

Three behaviors of the beta appear in this sequence: work continuing after a laptop is closed, sessions and files following the account to any device, and scheduled tasks running with every device offline.